Explaining why one skill lost a blind comparison and spotting anomalies across many benchmark runs are separate jobs with separate outputs. The first ends in suggestions for improving the losing skill. The second ends in observations about patterns across runs, and proposals for changing the skill are deliberately excluded from it. Both jobs belong to one agent definition, `agents/analyzer.md`, which ships with the skill-creator plugin in Anthropic's anthropics/claude-plugins-official repository on GitHub.